Yuki's kiosk app answers some of the agent's permission questions on its own, using rules stored in the app, with no person involved. She wants to report those answers accurately rather than label them as though a user had clicked a button.

The type that classifies a permission decision in the Claude Agent SDK for TypeScript is `PermissionDecisionClassification`. Version 0.3.336 added `config` to it, so that a host can report a permission answer that it made without asking anyone. The host is the app that runs the SDK, which in this case is Yuki's kiosk.

She updates to 0.3.336 or later and uses `config` as the classification whenever her stored rules supply the answer and nobody was asked.